# Decision guide: which Claude Agent SDK session function fits the user's action?

The Claude Agent SDK saves each conversation as a transcript on disk, and its Python package (`claude-agent-sdk` 0.1.51 or later) includes functions to read and organize those transcripts. Match the function to what the user just did.

| User action | Function |
|---|---|
| Opens the history sidebar | `list_sessions()` |
| Clicks a past conversation | `get_session_messages()` |
| Gives a conversation a name | `rename_session()` |
| Marks it as a favorite | `tag_session()` |
| Removes it from view | `tag_session()` with `"__hidden"` |
| Needs the file gone | `delete_session()` |

**Listing or reading?** Use `list_sessions()` for the rows. It returns what a sidebar needs to render, and it scales well since it relies on file stats plus head and tail slices instead of full transcript parsing. Call `get_session_messages()` once the actual conversation has to be displayed; it does so without starting the agent.

**Is frequent renaming or tagging a problem?** No. Both functions append a metadata entry, which is inexpensive, and whichever call came last determines the value.

**Hide or delete?** `delete_session(session_id, directory=...)` is a hard delete that removes the transcript file. In a user-facing interface, hiding is usually safer: tag the session `"__hidden"`, filter that tag out of the list view, and the data stays recoverable.

**Web or desktop?** The choice of front end does not change the functions. They are UI-agnostic, so a FastAPI route or an Electron IPC handler that wraps them serves as the sidebar's backend.